**Q: Can I show users the text from a response that ended with `model_context_window_exceeded`, as if it were a finished answer?**

Not as a finished answer. In the Claude Messages API, `stop_reason: "model_context_window_exceeded"` means the response filled the model's context window. Treat the response as truncated. Your code should route it away from the path used for `end_turn`, the value that marks a natural completion. In Python:

```python
if response.stop_reason == "model_context_window_exceeded":
    print("Truncated: the context window was filled")
```

This is a distinct value from `max_tokens`, which refers to the limit set in your request, so a check for `max_tokens` alone will miss it. For requests that enable Resumable Messages (beta), follow the Resumable Messages procedure for this stop reason instead.